**`lessonName` mode for OpenSciEd lessons**

`lessonName` is the title-based lookup mode of `find_curriculum_lessons`, a Learning Commons Knowledge Graph tool. The `k12-lesson-differentiation` skill (anthropics/k12-teacher-skills) has Claude use it when an OpenSciEd lesson's title is known but its curriculum position is not, whether the teacher named the title or it is visible in an uploaded or fetched lesson.

```
find_curriculum_lessons(author="OpenSciEd", lessonName="<words from the lesson title>")
```

Only distinctive content words are passed, with grade, unit and lesson numbers omitted. Results come back best-match-first.